# Claude's Memory With Sensitive Topics Off and On

Claude's memory, shared between chat and Claude Cowork since August 25, 2026, has a setting called "include sensitive topics in memory." What Claude stores depends on its position, with one group of exceptions.

**Setting off (the default).** Claude does not store topics related to personal or sensitive subject matter. Anthropic lists health, race, ethnicity, religious beliefs, politics and gender identity, along with other similar areas.

**Setting on.** Claude can save these topics. Anthropic's example is a gluten allergy, which Claude remembers when suggesting recipes. The company's stated reason for the option is that what some consider sensitive, others may consider useful for Claude to remember. Three conditions apply:

- The user sees a notice each time Claude saves something on one of these topics.
- Saving works going forward only. Nothing from before the setting was turned on is saved retroactively.
- The user can turn the setting off at any time.

**Either position.** Some information stays out of memory even when sensitive topics are turned on, which Anthropic says protects users' safety and privacy. The excluded group includes sensitive identification numbers (SSN, government ID numbers, etc.), criminal history, immigration status, and anything that violates Anthropic's Acceptable Use Policy (AUP). When Claude is unable to update memory to include information of this kind, it tells the user so.

A health detail and a government ID number are therefore treated differently: the setting decides whether Claude stores the first, while the second is not stored in either position.